**Choosing a pre-built skill by the document you need**

For a workbook with formulas, charts and formatting, the matching pre-built Claude skill is Excel, ID `xlsx`. A slide deck with charts and transitions calls for PowerPoint, ID `pptx`. A formatted document combining text, tables and images in PDF form comes from the skill with ID `pdf`, and a richly formatted, structured Word file comes from `docx`. These four make up the built-in skills reference in the Claude Skills Cookbook, whose Excel example passes the ID as `skill_id`.

```python
{"type": "anthropic", "skill_id": "xlsx", "version": "latest"}
```